`fallbacks: "default"` re-runs a request on another model when Claude Fable 5.2 (`claude-fable-5-2`) declines it. The `fallbacks` parameter is in beta on two platforms: the Claude API and Claude Models on Google Cloud (Anthropic managed). Using it requires the `server-side-fallback-2026-07-01` beta header. The parameter is one of two options for declined requests; the other is to build your own retry in application code.